**Connection pool and thread pools inside each Anthropic Java SDK client**

A connection pool and thread pools come with every client that the Anthropic Java SDK builds. They are more efficient when requests share them, so an application should create no more than one client. A temporary need for other settings does not justify a second one: `withOptions()` gives a modified configuration on top of the same pools.

```java
AnthropicClient client = AnthropicOkHttpClient.fromEnv();

AnthropicClient clientWithOptions = client.withOptions(optionsBuilder -> {
    optionsBuilder.maxRetries(42);
});
```